Priya, a solo developer helping a startup CEO, was tired of rebuilding the same client setup every time she wanted a hiring analysis. The Claude Cookbook's chief of staff notebook (published September 12, 2025), built on the Python Claude Agent SDK, wraps its agent loop in a helper, so one call runs the whole agent:

```python
from chief_of_staff_agent.agent import send_query

result, messages = await send_query(
    "/budget-impact hiring 3 senior engineers. Save your insights by updating the 'hiring_decision.md' file in /output_reports or creating a new file there",
    output_style="executive",
)
```

`send_query` belongs to the example project, not to the SDK. It takes four parameters: `prompt`, `continue_conversation`, `permission_mode` and `output_style`. The system prompt, max turns, allowed tools and working directory are set in the project's `agent.py`. The `/budget-impact` prefix is a custom slash command, a shortcut that expands to a full prompt defined in `chief_of_staff_agent/.claude/commands`.